**One model, any of five routing choices**

A developer who wants to switch routing prefixes on Amazon Bedrock without changing models needs a Claude model that accepts `global`, `us`, `eu`, `jp` and `au` alike. Three Opus models do: Claude Opus 5.5 (`anthropic.claude-opus-5-5`), Opus 4.8 (`anthropic.claude-opus-4-8`) and Opus 4.7 (`anthropic.claude-opus-4-7`). So do Claude Sonnet 5.5 (`anthropic.claude-sonnet-5-5`), Sonnet 4.6 (`anthropic.claude-sonnet-4-6`) and Sonnet 4.5 (`anthropic.claude-sonnet-4-5-20250929-v1:0`), which is deprecated. Claude Haiku 5.5 (`anthropic.claude-haiku-5-5`) and Haiku 4.5 (`anthropic.claude-haiku-4-5-20251001-v1:0`) complete the group.